**Q: PR Steward only pushes to the branch of the pull request it's working on, correct?**

Incorrect. PR Steward, the agent that works on a team's open GitHub pull requests, isn't confined to that branch in an Anthropic-hosted environment. A session can push to any branch in that repository that GitHub lets the Claude GitHub App push to. Anthropic's service allows such a push and leaves the decision to GitHub's branch rules, which cover only the branches that have rules. To have GitHub enforce reviews on what PR Steward pushes, require reviews with branch rules on the branches that matter, and keep the Claude GitHub App off each ruleset's bypass list.